**Leaving a setting out of Terraform should fall back to something at least as strict, right? Thinking of the guest policy on our Claude Tag workspace.**

You can't count on that. When `guest_policy` is missing from `settings`, the Anthropic Terraform provider clears the stored value, and the workspace or channel inherits the setting. If the stored policy was `restrict`, clearing it can let Claude answer while a Slack guest is in the channel.

To keep the restriction, declare `guest_policy` explicitly. Don't paste the API's shape, though: settings that are objects in the Claude Tag API, `guest_policy` included, take a different form in Terraform. The Terraform Registry page for `anthropics/anthropic` lists each resource's arguments. The API is a beta for Claude Enterprise organizations only.